Configuring a connector, adjusting project-level settings and applying a theme are three separate tasks in a Rill business intelligence project, and the Rill plugin in the Claude marketplace assigns each to its own skill. Theming goes to rill-theme, project-level settings go to rill-rillyaml, and connector configuration goes to rill-connector.